A subtitle-generation tool has one helper that marks any unfinished reply as still in progress, and its developer is about to reuse it when Claude asks to pause for a slow job.

That helper doesn't fit. With async tools on the Claude API, Claude pauses by calling the wait tool, and the answer to a wait call can't be a running result (`"status": "running"`). It's an ordinary `tool_result` block in the next `user` message. Late results, which are outputs for earlier async calls, go in the same message:

```json
{
  "role": "user",
  "content": [
    { "type": "tool_result", "tool_use_id": "toolu_02", "content": "A result arrived." },
    { "type": "tool_result", "tool_use_id": "toolu_01", "content": "Job 5 finished: 412 subtitles created." }
  ]
}
```

In this message, `toolu_02` is the wait call and `toolu_01` is the subtitle job. A final result needs no `status`, so the second block has none.